Events, resources and threads all sit beneath `/v1/sessions/{session_id}` on Claude Models on Google Cloud (Anthropic managed), and calls to them are authorized by `sessions.get`, `sessions.update` or `sessions.archive` in Google Cloud IAM. A new session comes from `POST /v1/sessions`, which needs `sessions.create`. Enumerating sessions with `GET /v1/sessions` needs `sessions.list`, and removing one with `DELETE /v1/sessions/{session_id}` needs `sessions.delete`. That brings the number of session permissions to six.